A graduate student works on a shared university server where every user has a storage allowance. After he saves a large dataset to his home directory, Claude Code reports that it can't renew his login, and he suspects his password.

Storage is the real cause. A Claude Code login refresh can fail when the disk holding the Claude Code config directory, `~/.claude` by default, is full. It can also fail when the user's own quota on that disk is used up. The error opens with either `Could not refresh your login:` or `Failed to refresh OAuth token:` and continues with the same explanation:

```
the disk that holds the Claude Code config directory (~/.claude by default), or your disk quota on it, is full
```

He has two things to check: free space on that disk and his personal quota. The Claude Code error reference lists both wordings under Authentication.